Recovering from a 404 error on a Claude message thread that was rebuilt from a threshold compaction summary (beta header `compact-2026-01-12`) means replaying from the `assistant` message that holds the `compaction` block. That message is now the beginning of the conversation copy kept by the application. For ordinary continuation right after the rebuild, the value to use is the `id` of the new thread's first response.